The `--name` flag of `az keyvault key create` sets the name of the Azure Key Vault key that you create for Claude's customer-managed encryption keys (CMEK). Give it a name that no other key in the vault uses. When the name matches an existing key, the command adds a new version to that key. This applies whether you run the command in Cloud Shell or in the Azure CLI.